An events company's script prepares a Slack channel for each conference. The script reports success and prints an ID, yet the planners open the channel and find that Claude hasn't been added. The developer suspects a silent failure.

The script made this Python SDK call to the Claude Tag API, the beta for Claude Enterprise organizations that configures Claude Tag (Claude as a teammate in Slack):

```python
client = anthropic.Anthropic()

channel = client.beta.organization.claude_tag.slack_channels.create(
    slack={"workspace_id": "T01ABCD2EFG", "channel_id": "C05HJKL6MNP"},
    settings={"instructions": "Keep answers brief."},
)
```

The call worked as designed. Setting up a channel does two things: it gives the channel an ID in the Claude Tag API, and it stores the channel's settings. Adding Claude to the channel in Slack is not part of setup, so the company's launch checklist has to treat that as a separate step.